The customer-inquiry-intake skill in the Claude for Manufacturing plugin names five formats in which a request for quotation (RFQ) arrives. They are a PDF drawing package with "can you do this?" in the email body, a spreadsheet with 40 line items and no drawings, a customer portal export with fields in an unfamiliar order, a phone photo of a marked-up print, and a forwarded thread where the requirement is in the fourth message down. The skill notes that an estimator might get all five in one week.